A software architect is puzzled by a familiar pattern. Every service on her platform passes its own review, yet she suspects the login path could still have a hole. She wants an example of how that happens.

Anthropic's article of October 6, 2026 describes one at Comcast. Claude Mythos Preview found a critical authentication vulnerability in a public-facing Comcast platform, and no single defective component caused it. It arose from the interaction of multiple systems and assumptions that appeared correct when reviewed independently.

According to Anthropic, Claude Mythos Preview identified the gap by maintaining context across code, configuration and application behavior. It reasoned across the software ecosystem rather than evaluating individual files or components in isolation. Because the gap emerged across multiple interacting components, it was difficult to detect through conventional approaches.